`ANTHROPIC_FEDERATION_RULE_ID` and the other federation environment variables should not replace a Workload Identity Federation profile when the Anthropic Terraform provider (`anthropics/anthropic`, beta) connects to the Claude API. They fail wherever the API accepts an identity token only once, which is the default on GitHub Actions. The cause is that `terraform apply` connects twice. A profile, selected with `ANTHROPIC_PROFILE`, saves the access token for the second connection, and the environment variables do not.